A mobile developer at a logistics company has been asked to add camera-based scanning to the app that drivers carry. The team has already chosen the Scandit Data Capture SDK, but she has never integrated it, and she wonders whether there is a plugin for Claude made for this library.

The Claude marketplace lists a plugin named Scandit SDK. It provides AI agent skills for integrating the Scandit Data Capture SDK, which matches her task of wiring that SDK into an application. The two names are close but refer to different things: Scandit SDK is the plugin in the marketplace, and the Scandit Data Capture SDK is the software that the plugin's skills help integrate. She can find the listing at https://claude.com/marketplace/plugins/scandit-sdk.